**Worked example: a support-ticket drafting system in aia-generation**

The aia-generation skill (ai-governance-legal plugin, anthropics/claude-for-legal) illustrates its AI impact assessment (AIA) with a system that uses a third-party LLM to draft initial responses to customer support tickets before human agent review. Suppose the team's `~/.claude/plugins/config/claude-for-legal/ai-governance-legal/CLAUDE.md` holds no seed structure, meaning no captured house format. Step 4 then has Claude use the default template; had a seed been captured, it would take precedence.

*Sections 2 and 3.* A generic "Harm if wrong" entry does not satisfy the template, which wants the most realistic worst case stated specifically. "User data" also fails, and specific fields must replace it. The author further records who the system acts on, scale, vulnerable groups, whose personal data is used, whether data goes to a vendor, and how the model was trained.

*Section 6.* The author answers whether a fundamental-rights impact assessment, such as one under EU AI Act Art. 27, is required. If it is, it remains a separate deliverable. A company whose `AI role` is `Both` also completes the "As provider" and "As deployer" table.

*Section 8.* "AI hallucination" is too generic. The skill's better version reads: "Model may generate plausible but incorrect legal citations — support agents have no current verification step before sending to customers". That row then needs L/M/H likelihood and impact, a specific control, a status of Done, Planned or Gap, and an owner. Residual risk is assessed afterward.

*Section 9.* One of APPROVED, APPROVED WITH CONDITIONS, CHANGES REQUIRED or NOT APPROVED is selected. Conditions carry owners and deadlines, and any privacy review points to `/privacy-legal:pia-generation` if that plugin is installed. Sign-off comes last.